The claude-quickstarts Cloudflare Worker self-hosted sandbox demo is deployed with npm and Wrangler:

```sh
cd cloudflare-worker
npm install
npx wrangler secret put ANTHROPIC_ENVIRONMENT_KEY
npx wrangler secret put ANTHROPIC_WEBHOOK_SECRET
npx wrangler deploy
```

After `npm install`, the `env_...` ID from the setup step goes into `wrangler.toml` as `ANTHROPIC_ENVIRONMENT_ID`. The webhook secret can be any placeholder at this stage. The final command prints the Worker's URL, in the form `https://self-hosted-sandbox-worker.<you>.workers.dev`.